**Four checks before running a Zoom integration request**

Before executing an operation, a backend for a Zoom integration can put each request through four gates. First comes the presence of a token, second its validity, third whether it carries the scopes the operation needs, and last whether there is access to the resource itself. Every gate must pass, and failing an early one means the later ones are never reached. This ordering comes from the authorization decision flowchart in the authorization-patterns reference of the partner-built Zoom plugin for Claude, offered as a pattern for developers' own code.